# Troubleshooting: Approve Connector Request returns 400 or 403

**Applies to:** `POST /v1/organizations/connector_requests/{directory_connector_id}/approve` in the Admin API, which enables a directory connector and approves the members who asked for it. The endpoint is part of the beta Connectors API for Claude Enterprise organizations. Claude Platform (Claude Console) organizations and organizations with HIPAA readiness enabled have no access. A `404` can mean that the request lacked `anthropic-beta: ce-connectors-2026-09-16`. The codes below appear in `error.details.error_code`.

## `connector_request_denied` (400)

The Connector Request was denied and nobody is waiting on it, so it cannot be approved. There are two ways forward. One is to enable the connector in claude.ai's settings. The other is to remove any Connector Request Block, which prevents members from asking for the connector, and to approve after a member asks again.

## `legal_attestation_required` (400)

Your organization has to accept legal terms every time it enables a connector. Only a signed-in owner can accept them, which rules out enabling the connector through the API. Ask an owner to enable it in claude.ai, and the Connector Request becomes approved as a result.

## `too_many_connector_requests` (400)

More connector requests exist than the endpoint can read in a single call. Sending the request again will not help. Read the error message, which says which filter, if there is one, narrows the call.

## Two further codes

The endpoint can also answer with `cmek_key_disabled`, which comes with HTTP status 400, and with `sandbox_egress_restricted`, which comes with HTTP status 403.